**Receiving reasoning live and resubmitting it later**

A multi-turn assistant built on the Claude API has two jobs where reasoning is concerned: take it in while a response streams, and include it in a later request. The API supports both. The pieces that stream out and can be returned are called thinking blocks and redacted thinking blocks, which come from the thinking feature. Returning a block doesn't guarantee that it stays in the context, because retention of earlier thinking varies by Claude model.